Managed Agents: Slack is a Slack bot backed by a Claude Managed Agent, published in Anthropic's claude-quickstarts repository. It is built as a stateless webhook bridge, with no database and no long-lived connection. An `@mention` creates a Managed Agents session and stores the channel and thread in the session's metadata. The `session.status_idled` webhook reads that metadata back to post the reply in-thread.